**Turning on fast mode in a Slack thread**

*How do I enable fast mode for Claude in Slack? Anything needed first?*

Send the `!fast` command in the thread you want to speed up:

```text
@Claude !fast
```

Claude posts a reply in that thread to confirm. There is one prerequisite: fast mode becomes available only after an Owner allows it for your organization, so check with an Owner if that hasn't happened yet. Fast mode is part of Claude Tag, which runs on Team and Enterprise plans, and it trades a higher cost per token for faster output in the thread where you turn it on.